**Our customers are linked with `billing:attribution`, and we now want `offline_access` too. I figure the new scope just gets added to the existing connection and the ID stays put, right?**

The ID changes. In Claude Platform Linked billing (beta), a connection is the link between a customer's Claude organization and one of your user profiles. When a customer approves scopes that differ from the ones their connection has, such as `offline_access` added to `billing:attribution`, the code exchange ends the earlier connection along with its OAuth tokens. It then creates a new connection under a new ID.

Your back end should store both the new connection ID and the new OAuth tokens from that exchange, replacing the old values for that customer.